**Q: Which pipeline and forecasting skills come with the sales plugin in Anthropic's knowledge-work-plugins repo?**

There are six. The sales plugin in Anthropic's knowledge-work-plugins GitHub repository groups them under the heading "Pipeline and forecast": `pipeline-review`, `crm-hygiene-check`, `forecast`, `team-pipeline`, `rep-context` and `win-loss-review`.

In short, `pipeline-review` checks pipeline health stage by stage, `crm-hygiene-check` audits opportunity records without changing them, and `forecast` writes the narrative for a forecast call. Sales leaders get `team-pipeline` and `rep-context`, and `win-loss-review` looks for patterns in recently closed deals. A skill runs when your request matches it, or you can call it by name.